Data in a bucket in your own cloud account isn't all treated alike when Anthropic writes it there. Your team can't read one kind, can read a second kind, and shares read access to a third kind with Anthropic. The consequences of a failed write also depend on the kind of data. These kinds are named, in that order, Sealed Safety Data, Transcripts, and Safety Correspondence, and they are the three data categories of customer-owned storage in the Enterprise Frontier Safeguards beta.